**The missing `id` field in MCP notifications**

The `id` field, which correlates a JSON-RPC request with its response, is absent from Model Context Protocol (MCP) notifications such as `notifications/tools/list_changed`. This follows JSON-RPC 2.0 notification semantics, under which no response is expected or sent. In this protocol version 2026-07-28 example, the top level has only `jsonrpc`, `method` and `params`:

```json
{
  "jsonrpc": "2.0",
  "method": "notifications/tools/list_changed",
  "params": {
    "_meta": {
      "io.modelcontextprotocol/subscriptionId": 4
    }
  }
}
```